An organization on the Enterprise plan that wants a retention period for Claude's sessions in Slack has a dedicated control for it; other plans don't have the setting. The control can delete Claude Tag sessions and sessions they start, and nothing beyond those, and it works apart from the retention periods listed next to it. To find it, open **Organization settings > Data and privacy**, go to **Data retention**, and look for **Retention period for Claude Tag sessions**.